A forward proxy's certificate authority (CA) certificate is what lets a container image of an MCP tunnel in Claude Enterprise accept connections that the forward proxy inspects by intercepting TLS. Any tunnel image whose connections are inspected must trust that CA, so you build your own version of the image with the certificate added. The same trust allows the forward proxy to read tunnel tokens. For that reason, limit your builds to the images that your inspection choice requires.